**Runbook: An API Key Was Found in an Archived Memory Store**

*Applies to:* Claude Managed Agents memory stores (public beta, header `agent-memory-2026-07-22`), the workspace-scoped document collections that persist across agent sessions.

*Situation:* an engineer notices that a memory, meaning one text file in a store, contains an API key. The store has since been archived.

**Why this needs action.** Memories are returned verbatim into future contexts. A key written once is replayed into every later session that mounts the store, which is why credentials, API keys and tokens must never be put in memory stores.

**Step 1: Confirm that cleanup is still possible.** It is. After archiving, the API continues to let you read memories, delete memories, redact past versions, and delete the store itself.

**Step 2: Delete the memory** that holds the key.

**Step 3: Redact the affected versions.** Each mutation of a memory produces an immutable memory version with a `memver_...` ID and an `operation` of `created`, `modified` or `deleted`. These snapshots form an audit trail and support point-in-time rollback and redaction. The remedy for a written secret has two parts, deleting the memory and redacting the versions involved, so do not stop after Step 2.

**Step 4: Move the secret to the right place.** Vault credentials of the `environment_variable` type are where Managed Agents secrets belong. Use one of those in place of a note in memory.

Steps 2 to 4 are the same for a store that is still active.